**`didn’t start. To run it, type it yourself` and the `/subtask` variant**

Two Claude Code messages point to a limitation of Remote Control: any message containing `didn’t start. To run it, type it yourself`, and the message `/subtask only runs when you type it yourself in this session`. Both mean that the command has to come from you directly. The remedy is the same for each: type the command yourself, either in the terminal or in the Claude mobile app.